**How to assemble the valuation pages in the initiating-coverage skill**

These steps follow Phase D of Task 5 (Report Assembly) in the initiating-coverage skill, part of the equity-research plugin in Anthropic's financial-services repository. Phase D tells Claude to build Section 4, Valuation Analysis (pages 31-40), by combining text copied from Task 3 with Excel data.

1. **Gather the inputs.** Open Task 3's markdown valuation file with the Read tool and locate its DCF Analysis, Comparable Companies and Price Target sections. Use the XLSX skill for the valuation tabs, which Task 3 added to the Task 2 model file.

2. **Build the DCF (discounted cash flow) part.** Convert the text to Word paragraphs and insert the mandatory sensitivity heatmap. Add a DCF Key Assumptions table (Assumption, Value, Source) from the DCF tab. Add a sensitivity matrix showing valuation at each combination, with WACC (weighted average cost of capital) values as rows and terminal growth as columns. Finish with the DCF waterfall chart.

3. **Build the Comparable Companies table, marked critical.** Include 5-10 peers plus the target company. The columns are Ticker, Market Cap, EV/Revenue and EV/EBITDA (each LTM and NTM), P/E (NTM), Revenue Growth and EBITDA Margin. EV means enterprise value, LTM last twelve months and NTM next twelve months. Verify that the Maximum, 75th Percentile, Median, 25th Percentile and Minimum rows are present.

4. **Summarize the methods.** Insert the mandatory valuation football field chart. Then create the Valuation Summary table for DCF, Comps and, if applicable, Precedent Transactions, with the columns Method, Low Case, Base Case, High Case, Weight and Weighted Value.